Most of the manual work in collecting vendor bills can be removed for good by setting up the inbox once, according to a skill that Anthropic publishes. The setup has two parts: a mail label for accounts payable, and a forwarding address that the owner uses with vendors. Claude offers it when the owner has no such label yet. The instruction and the claim both come from ap-processor, a skill in the Small Business plugin.